`<meeting_service_interface.h>` and `<meeting_service_components/meeting_closedcaption_interface.h>` are the two headers that the partner-built Zoom plugin's Windows captions guide lists under "Required Headers". A C++ program that uses closed captions and live transcription in the Zoom Meeting SDK for Windows needs both of them. The second one lives in the `meeting_service_components` directory.

```cpp
#include <meeting_service_interface.h>
#include <meeting_service_components/meeting_closedcaption_interface.h>
```